**I'm new to this, and the discount is only half the problem for my agency. Did Anthropic say anything about help actually getting Claude up and running when it announced the GSA deal?**

It did. In its October 27, 2026 announcement of an agreement with the General Services Administration (GSA), Anthropic said that a program to help government agencies implement Claude would follow in the coming weeks. The program was described as upcoming at that point, alongside the agreement's main term: 40% off Claude Enterprise, Claude for Government, and the Claude API for government agencies, including state, local, tribal, and territorial governments.